A conversation on the Claude API can be shortened by replacing earlier messages with a signed summary that the Messages API produces on request. The summary comes back as a `compaction` block, and it goes first in later requests instead of the messages it covers. To ask for it, send the top-level `compaction` parameter along with the `compact-2026-09-04` header. This on-demand compaction feature is in beta.